Asana AI Teammates is governed by three principles, as described by Arnab Bose, Asana's Chief Product Officer. First, admins control whether users can access AI Teammates, and users control which ones are active, what they access and what actions they take. Second, every action is recorded in task history, so it is visible and auditable. Third, customer data is never used to train models, so Bose said no new governance policies are needed to use AI Teammates.